# Troubleshooting hosts on a Claude Tag connector

These entries cover the connect form that admins use to give Claude a credential for a tool in Claude Tag. The form's **Allowed websites** field, on the **Advanced** tab, names the hosts that the credential may be sent to.

**Test connection fails, but the key is valid.** On forms that have a **Test connection** button, the test can go to the service's default host instead of the host you typed. A key for a regional or self-hosted instance can therefore fail the test and still work. A failed test does not block saving, and the credential travels only to the hosts you listed.

**The prefilled host is for another region.** Some services fill in a default host that may differ from your account's region. A Datadog key is one case: it works only against your account's own Datadog site, such as `api.datadoghq.com` or `api.datadoghq.eu`. Check the host before saving. When it is wrong, replace it with your service's API host; do not add yours next to the prefilled one.

**The connector won't save.** Look for an `anthropic.com`, `claude.ai`, or `claude.com` host in **Allowed websites**. An entry such as `api.anthropic.com` prevents saving.

**The wrong host or name is already saved.** Go to the connector's page, find the credential's row in the **Access from** table, open its **⋮** menu, and select **Edit**. In the **Edit connection** dialog the label differs from the connect form: where hosts can be changed, the field is called **Allowed hosts**.